# Decision Guide: Picking a Task Skill in the Arfiti Plugin

Five skills in the Arfiti plugin for Claude each handle a single unit of accounting work in the Arfiti finance system. The item in hand decides which one applies. "MCP tools" below means the tools of Arfiti's Model Context Protocol connector.

**A vendor bill has arrived.** Use `arfiti-bill-processing`. It takes one incoming bill from start to finish through the MCP tools only. The steps include reading the document, finding or delegating the vendor, and selecting accounts and tax codes from inputs such as vendor defaults and history.

**Only the ledger account for a purchase is in question.** Use `arfiti-account-choice`. The purchase can be a line of a supplier bill or a card charge that the bank agent posts. The skill works from the records in a fixed order of authority, in which the client rule comes first and the vendor default second.

**Statement lines are still unreconciled.** Use `arfiti-bank-statement-lines`, which settles them through the MCP tools for one bank account or one card programme. It can confirm a payment-batch line, or post a bank entry or payment through `submit`.

**Contracts need to be billed.** Use `arfiti-billing`, whose unit is one legal entity. Through the MCP tools it runs the governed billing operation, reads which contracts were billed, skipped or held along with the reasons, and gets the usage that is missing.

**The accounting setup has a problem.** Use `arfiti-configuration`, which resolves one such problem through the MCP tools. Its areas include accounts, posting profiles, transaction-type posting links, fiscal periods, payment terms and tax codes.